During an office move, a radio station group's network engineer cleared the old address ranges from Claude's list of permitted networks and left the switch on, planning to add new ranges later. A developer's status bot then reported the restriction as not enabled, and the engineer suspects the bot.

The bot is reading correctly. It uses the Compliance API's effective organization settings endpoint, `GET /v1/compliance/organizations/{org_uuid}/settings`, whose rows show the enforced state rather than the last-stored configuration. The row `ip_allowlist_enabled` is `true` only while two conditions hold together: the allowlist is on, and it has at least one active range. A switched-on allowlist with no active range fails the second condition.

To make the message clearer, the developer has the bot print the `ip_allowlist_ip_ranges` row next to the flag. Once the engineer adds an active range, a new request reflects it, since the response is read live.